Several data engineers at an energy company have connected small tool servers of their own, running on their Macs, to Claude Desktop on 3P. The endpoint administrator assumed that the company's sandbox covered them, because Code sessions start through a corporate launcher that runs Claude Code inside that sandbox.

Users' local MCP servers are among the tools that Claude Desktop itself runs, outside the launcher and outside the launcher's sandbox. To turn them off, the administrator sets `isLocalDevMcpEnabled` to `false`.

The setting is broader than the gap that it closes. It also stops local servers that run inside the sandbox, so engineers lose those as well, and she should tell them before making the change. Local MCP servers are only one of the groups that run outside the sandbox; the Terminal pane's tools and the pull request tools, for example, are turned off through `disabledBuiltinTools`.